**Q: Okay, so I run the ip-legal patent triage and it finishes. Where does the write-up go, and what should I expect at the end of it? I'm not a lawyer, if that matters.**

It does matter. The fto-triage skill in Anthropic's claude-for-legal ip-legal plugin writes its freedom-to-operate triage memo to the matter folder or the practice outputs folder, and applies a work-product header according to the user's role. The memo ends with recommended next steps and a willfulness note, which says that knowledge of specific patents factors into willfulness if the company proceeds without further counsel review. When the role is non-lawyer, as in your case, the ending also includes the skill's non-lawyer gate, and the output is framed as research to take to counsel.